**Replacing trial and error with a mental model**

An operations lead at a logistics firm keeps a spreadsheet of tasks that AI handled well and tasks it fumbled. The list grows every week, yet he still can't guess the outcome of a new task, because he has examples and no underlying picture.

Claude Academy's "AI capabilities and limitations" is meant to supply that picture. Its aim is to build an accurate mental model of what large language models can and cannot do. It covers five topics: next-token prediction, knowledge, working memory, steerability, and context limits. He can work through those topics and then reread his spreadsheet with them in mind. The item opens the "Capabilities and limitations" part of Claude Academy's "How AI works" collection, which is the second of its three parts.